**Official MCP SDKs and client credentials**

The official Model Context Protocol (MCP) SDKs for TypeScript and Python include built-in support for client credentials authentication, the flow in which an application proves its own identity with a client secret or a signed JWT instead of a user logging in. Both SDKs handle token acquisition automatically, and both handle token refresh automatically. A developer creates a provider object with the credentials and connects to the MCP server through it.